Refining stages, expanding data models, and reframing the workflow are three ways Claude can revise an application design during a dialogue with a user, regenerating it as the conversation evolves. Such iteration is possible because generation happens through a single tool call. That call goes through the Pega Blueprint connector, which gives Claude access to the AI-powered application design tool Pega Blueprint.